**Sprint ticket: upgrade the parcel-tracking chatbot to Claude Haiku 5.5**

*Goal.* The chatbot calls the Claude API with Claude Haiku 4.5 today. We want it on Claude Haiku 5.5, with the prompt reviewed before the switch.

*Reading.* Anthropic's prompt engineering reference covers current Claude models, including Claude 4.6 and later models and Claude Haiku 4.5. It has three parts, and this ticket uses them all:

1. Model-specific guidance says where one model behaves differently and what to change in the prompt. Read "Prompting Claude Haiku 5.5" first.
2. General techniques come next.
3. Migration considerations say what to change in prompts written for earlier generations.

*Subtasks.* The Haiku 5.5 guide lists eight differences from Haiku 4.5. Give each one an owner:

- [ ] System prompt adherence in chatbots
- [ ] Mid-turn user messages
- [ ] JSON output with your own tools
- [ ] Search
- [ ] Effort levels
- [ ] Safeguard refusals
- [ ] Early stopping in long agent prompts
- [ ] Verification on coding tasks

The last two may not affect a short tracking conversation. The owner should record that decision instead of deleting the line.

*Caution on JSON.* A teammate suggested reusing notes from a Claude Sonnet 5.5 project. The topics have different names: Sonnet 5.5 differs in JSON output on reasoning tasks, while Haiku 5.5 differs in JSON output with your own tools. The bot defines its own tracking tool, so the Haiku 5.5 topic is the one that matches.

*Acceptance criteria.* A technique tied to a named model was measured on that model, so anything borrowed from Sonnet 5.5 must be tested against our own evaluations on Haiku 5.5 before it merges. Techniques that name no model apply to current Claude models generally.